**`fallback-credit-2026-07-01`: fixed in Go and PHP, adjustable elsewhere**

`fallback-credit-2026-07-01` is the beta that the Claude SDKs' client-side refusal fallback middleware (itself in beta) adds to the requests it handles. The Go and PHP SDKs always send it. Python, TypeScript, C#, Java and Ruby send it as the default value of the middleware's `betas` option, which you can change. With `betas` set to an empty list, no betas are added and refusals come back without a credit token.